The check on a restored self-hosted Claude Managed Agents deployment is a test session. Once the sandboxes are started, open a session and ask the agent to run a command. A command that runs is the signal to start your clients again. If it doesn't run, leave the clients stopped and troubleshoot the deployment.